# Flashcards: predict what the deployment does next

Each card describes an event affecting a scheduled deployment in Claude Managed Agents (beta), which starts agent sessions on a cron schedule and logs attempts as deployment runs. Cover the back and predict the result.

**Front:** The 09:00 trigger of an hourly schedule is rate-limited while creating its session.
**Back:** A `session_rate_limited_error` run is recorded immediately. There is no retry, and the next attempt is the 10:00 occurrence.

**Front:** A session is already running and one of its underlying API calls is rate-limited.
**Back:** The session deals with that limit itself.

**Front:** A teammate archives the deployment's agent.
**Back:** The same operation archives the deployment, and no deployment run is recorded.

**Front:** A teammate deletes the agent instead.
**Back:** The next scheduled trigger notices that the agent is gone and archives the deployment. Again no run is recorded.

**Front:** You want to edit an archived deployment and restart its schedule.
**Back:** You cannot. Archive is terminal: the schedule has ended and modification is closed. Pause is the operation for a schedule that should resume.

**Front:** The agent gains a new version and the deployment is left untouched.
**Back:** Runs continue on the version the deployment already had.

**Front:** You want runs to use that new version.
**Back:** Update the deployment and pass the agent's existing ID again in `agent` (`Agent` in C# and Go). This moves the deployment to the agent's latest version.